Agents sometimes name a tool that their session does not have enabled. The Claude Managed Agents (beta) server rejects such a call outright, and no permission policy (`auto`, `always_ask`, or `always_allow`) is consulted. On the resulting tool use event you see the outcome `evaluated_permission: "deny"`, while the object that usually identifies the deciding policy, `evaluation`, is left off. Sessions with async tools have their own rules on which of these calls produce an event.